**The `read_file` tool definition (Python)**

`read_file` is the one tool in Anthropic's beta Python example of reminding a quiet Claude agent. Its definition has a `name`, a `description` and an `input_schema` requiring a string `path`. When Claude calls it, the loop gets the argument through `block.input.get("path")` and answers with a `tool_result` whose `tool_use_id` equals `block.id`, marking `is_error` true for a file that doesn't exist.

```python
{
    "name": "read_file",
    "description": "Read a text file from the project.",
    "input_schema": {
        "type": "object",
        "properties": {"path": {"type": "string"}},
        "required": ["path"],
    },
}
```